**Claude for Government release 2026.09.03.1: scope shown on Admin Console pages**

Release 2026.09.03.1 of Claude for Government improved the Admin Console for tenant admins who manage several organizations. From that release, every page of the Admin Console showed which organization or tenant the admin's changes apply to. The improvement covered all pages of the console, so an admin could read the scope of a change on whichever page they were editing.